The "coordination tax" is the term Asana Chief Product Officer Arnab Bose used for the cost of keeping people's work aligned, and he said AI actually increases it. Speaking with Anthropic about Asana AI Teammates, he gave the example of a marketing manager who uses an AI agent to draft a brief in five minutes. That manager still runs into bottlenecks with rounds of reviews and with syncing to a launch timeline that multiple teams depend on.